A solar-panel installer's back office has several recurring agent jobs, and every failure alert reads "job failed". The developer wants the alert to say what went wrong.

Each job is a scheduled deployment in Claude Managed Agents (beta header `managed-agents-2026-04-01`). Every trigger attempt writes a deployment run record, and a failed one carries an `error` whose `type` explains why session creation was rejected. The types include:

- `session_rate_limited_error`: the trigger was rate-limited.
- `environment_archived_error`, `agent_archived_error`, `vault_archived_error`: an archived resource.
- `vault_not_found_error`: a missing vault.
- `unknown_error`.

The list isn't exhaustive, so the alert code needs a default branch. The TypeScript SDK fetches failures only:

```typescript
for await (const run of client.beta.deploymentRuns.list({
  deployment_id: deployment.id,
  has_error: true,
})) {
  console.log(run.created_at, run.error?.type, run.error?.message);
}
```